"I told the session to stop, so how do I know it stayed stopped?" The question comes from a developer of a language-flashcard generator who has just reactivated an agent and sent its session a `user.interrupt` event.

A self-hosted Claude Managed Agents server gives the answer through status and events. As an administrator, wait a few seconds, read the session's status, and list its events with `order` (`Order` in C# and Go) set to `desc`, which puts the newest first.

Either of two results means you can stop. The session is `idle` and no `session.thread_status_running` event is newer than the last interrupt. Or the session is `idle` and its newest `session.status_idle` event has a `stop_reason.type` of `budget_reached`. With any other result, send `user.interrupt` by itself again and repeat the check.